**When global instructions are too rigid**

Global instructions reach Claude in every chat, and a user may want more flexibility than that. The alternative depends on the need. For background that Claude should consult selectively, the user can store files where Claude can reference them. For instructions about one kind of job, a set that loads only when triggered fits better. To have Claude itself record important things as they are shared, there is a note-taking feature that must be turned on. These three options are, in order, a folder with files, a skill, and Claude's memory.